Two ad platforms report different sales counts for the same week, and the analyst at a meal-kit company has to explain the gap to her director. She suspects the platforms are counting different things.

Automations.app's Ads Reporting & Optimization plugin, listed in the Claude marketplace, includes a skill for this called ads-attribution. It tells Claude to record the attribution window and the attribution model for each platform. It also tells Claude to keep five kinds of numbers apart: clicks, views, modeled results, conversions by interaction date and conversions by conversion date.

With the window and model written down per platform, the analyst can see under which rules each count was produced. With the five categories separated, she can avoid comparing a figure dated by interaction against one dated by conversion.